When a Zoom user's last name changes from "Smith" to "Smith-Jones", a handler can see both values in one message. The new value is under `payload.object` with the other current fields, and the earlier one is under `payload.old_object`:

```json
"old_object": {
  "last_name": "Smith"
}
```

This before-and-after shape comes from the sample payload that the Zoom plugin for Claude gives in its WebSockets event reference for the `user.updated` event.